Owen's team at an insurance software vendor uses Claude Platform on AWS. A friend sent him a command that lists an organization's key configs, but it points at `api.anthropic.com` with a bearer API key, while Owen's shell holds AWS credentials.

On Claude Platform on AWS, the List External Keys call keeps its path, `/v1/organizations/external_keys`, but goes to a regional AWS host. The request is signed with SigV4, the AWS request-signing scheme, and also sends a workspace ID header:

```bash
curl https://aws-external-anthropic.$AWS_REGION.api.aws/v1/organizations/external_keys \
    -H 'anthropic-version: 2026-10-21' \
    --aws-sigv4 "aws:amz:$AWS_REGION:aws-external-anthropic" \
    --user "$AWS_ACCESS_KEY_ID:$AWS_SECRET_ACCESS_KEY" \
    -H "x-amz-security-token: $AWS_SESSION_TOKEN" \
    -H "anthropic-workspace-id: $ANTHROPIC_AWS_WORKSPACE_ID"
```

Owen's region appears twice, in the host name and in the signing string. His access key and secret go in `--user`, the session token goes in `x-amz-security-token`, and the workspace ID goes in `anthropic-workspace-id`.